**Q: I'm new to securing MCP servers. What do the example servers in the MCP authorization tutorial actually protect, and what kind of token do they want?**

The example servers in the Model Context Protocol (MCP) authorization tutorial for protocol version 2026-07-28 are small. Whether you pick TypeScript, Python or C#, the server exposes a single tool named `add`. It runs at `http://localhost:3000/mcp`.

To get through, a client needs an access token that meets two conditions. It must carry the `mcp:tools` scope, which is the named permission the server requires. It must also be a JWT (JSON Web Token) signed with the RS256 algorithm. The MCP server only validates these tokens. A separate role, the authorization server, authenticates the user and issues them.